**Why servers can no longer poll clients for tasks**

Once SEP-2260 declared unsolicited server-to-client requests invalid in the Model Context Protocol, a server could not poll a client about a task, since each such poll is unsolicited by definition. That made one arrangement from SEP-1686 impossible to express: clients hosting tasks for elicitation and sampling. These client-hosted tasks are accordingly dropped by SEP-2663, the Tasks Extension proposal created on 2026-04-27 and now kept as a historical record that excludes post-finalization protocol changes.